**Once delegation is fire-and-forget, how can the lead agent ever pause on purpose?**

*I worry it'll have no way to hold off until a helper reports back.*

Give it a tool for exactly that. When the tool that starts a subagent returns immediately, the Claude Fable 5.1 lead agent should have a second, separate tool that it can call to wait for a result. Starting and waiting then become two distinct actions, and the lead calls the wait tool instead of being halted by your harness after every delegation. Finished results still reach the lead in a later `user` message once they're ready. Expect the waiting option to get real use: Claude Fable 5.1 still often waits, even when it could continue with other work.